Over-provisioned workloads inflate a cloud bill, and they can be found by setting what is used next to what is reserved. Two resources are measured this way, CPU and memory. The Control Plane plugin for Claude makes this used-against-reserved comparison, as stated in its listing on the Claude marketplace.